**Why the delete option is missing on a Claude project**

If you want to delete a classic Claude project and see no option to do so, check whether the project is archived. Claude doesn't allow deleting a project in that state. Make it active first: navigate to the project, click the three dots ("...") in the upper right corner, and confirm that you want to unarchive it. Unarchiving is the step that brings the delete option into view. Remember that a deletion can't be reversed.